**Q: Why would a Datadog API call give me a 403 when I'm sending both keys?**

Permissions are the place to look. Datadog application keys, sent in the `DD-APPLICATION-KEY` header, inherit the role of the user who created them. The Datadog API reference in the `datadog-api` skill of Anthropic's claude-tag-plugins repository lists three common causes of a `403`:

- A read-only user is trying to mutate something.
- An org-scoped key is being used in the wrong org.
- The key lacks the `logs_read_data`, `monitors_write` or `incidents_read` RBAC (role-based access control) permission.

To see whose role a key carries, `GET /api/v2/current_user` shows who the application key belongs to.